**Old access token stopped working early**

*I refreshed a Claude Linked billing customer's tokens well ahead of expiry, and soon after, a process still holding the previous access token broke. Bug?*

That's expected. After a refresh, the earlier access token stops working within a few minutes, so move every process to the new one promptly.

The response from `auth.claude.com` contains a new `access_token` and a new `refresh_token`. Their lifetimes, in seconds, are in `expires_in` and `refresh_token_expires_in`. The returned refresh token replaces the one you sent; store it before you use the new access token. Linked billing is part of Claude Platform OAuth, a Beta Service, where parameters and behavior can change.